**Q: Can I delete my refusal-handling code now that Claude Fable 5.1 is out? A colleague said wrongly blocked requests are fixed.**

Keep it. Your colleague is partly right: the safety classifiers on Claude Fable 5.1 produce fewer false positives (benign requests blocked by mistake) than those on Claude Fable 5 did at launch. Finding vulnerabilities in source code is also permitted.

Fewer isn't zero, though. False positives still happen on Claude Fable 5.1, and the Claude API signals a blocked request this way:

```text
stop_reason: "refusal"
```

Your application should go on checking for that value. Three situations raise the odds of a false positive: asking whether a program compiles, working in a lesser-known programming language, and tools that return base64-encoded data into the model's context.